# A Workbook Without Excel Open: The Role of xlsx-author

Anthropic's financial-services GitHub repository offers its agents in two ways from one source: installed as a Claude Cowork plugin, or deployed through the Claude Managed Agents API. Spreadsheet work differs between the two, and the `xlsx-author` skill in the earnings-reviewer agent plugin covers the managed-agent side. A managed-agent session may have no Office app open, so the skill writes a .xlsx file to disk instead of operating a live Excel workbook. It describes this mode as headless.

The skill also marks its own limit. In Cowork plugin mode, where `mcp__office__excel_*` tools are available, it instructs Claude to use those tools instead, because they drive the user's live workbook and include review checkpoints. `xlsx-author` serves only as the fallback that produces a file in headless runs.

Among the conventions the skill sets for its workbooks, one concerns verification. The workbook must have a Checks tab whose balance checks tie the model out and display TRUE or FALSE. Confirming that the balance sheet balances is one example the skill names, and confirming that cash flow ties to cash is another.

A second convention concerns figures that appear in other documents. Whenever a deck or memo references a value from the workbook, the skill calls for a named range, meaning a cell or range that carries a name, for that value.